**Q: Grid channel entries in `anthropic_beta_claude_tag_slack_workspace` use Slack's native IDs rather than `slch_` ones, correct?**

Correct. This Anthropic Terraform provider data source describes a Slack workspace connected directly or through Slack Enterprise Grid, and its `sources` attribute names the settings level each setting's value comes from. Both `sources.model.slack_grid_channel` and `sources.reply_mode.slack_grid_channel` hold a read-only `slack` attribute with Slack's own identifiers for the channel under that other workspace. It has two Strings:

- `channel_id` is Slack's identifier for the channel, starting with `C` or `G`, such as `C0456EFGH`.
- `workspace_id` is Slack's identifier for the workspace the channel is in, starting with `T`, such as `T0123ABCD`.

A full path is `sources.model.slack_grid_channel.slack.channel_id`.